Two questions about a Claude Tag Slack channel have read-only answers in Terraform: which settings level each value in `settings` comes from, and when the channel was set up. The setup time counts whichever route was used, and it stays fixed while the channel's `id` stays the same. On the Anthropic Terraform provider's `anthropic_beta_claude_tag_slack_channel` resource, the first answer is in `sources` and the second is in `created_at`.